**Redirecting a Managed Agents run that is already under way**

Redirecting a Claude Managed Agents agent mid-run can be done in two ways. A plain text event sent while it works is permitted and takes effect at the next turn boundary. An interrupt followed by new text, both in one `events` array posted to `/v1/sessions/$SESSION_ID/events`, stops the agent and points it somewhere else:

```json
{"events":[{"type":"user.interrupt"},{"type":"user.message","content":[{"type":"text","text":"..."}]}]}
```

The text event in both cases, which also starts and resumes sessions, is `user.message`.